**Q: Say we revise the consent form halfway through a study. What does the clinical-trial-protocol skill's compliance wording say about people who already signed the old one?**

Both template Statements of Compliance in the skill, found in Anthropic's anthropics/healthcare repository, handle this in two parts. First, all changes to the consent form must be approved by the Institutional Review Board (IRB). Second, a determination will be made on whether new consent needs to be obtained from participants who consented using a previously approved consent form.

The wording calls for a decision on re-consent and does not make re-consent automatic. Since the language appears in statement (1) and in statement (2), the choice of template does not change these two commitments.